**A concrete goal versus a vague one for a Claude Skill**

"Help with my finance stuff" is a weak goal for a skill, while "Extract financial data from PDFs and format as CSV" is a strong one, since it specifies the input format, the operation to perform and the output expected. Anthropic uses this pair in its guide "How to create Skills" to illustrate where an author of custom instructions for Claude should begin: with the problem itself, meaning the task, the triggers, the picture of success, and any edge cases or limitations. The guide calls this opening step understanding the core requirements.